**Change request: issue a new token for the staging MCP tunnel**

**Scope.** One host running MCP tunnels on Claude Platform (research preview) under Docker Compose, installed with programmatic access through Workload Identity Federation.

**Method.** Two rotation methods exist. Deployments without programmatic access use **Rotate token** on the tunnel detail page in the Claude Console, which invalidates the current token at once. Ours has programmatic access, so we raise the token version and re-run the setup component (the `setup` Compose service). Either method concludes with a new `TUNNEL_TOKEN` and a cloudflared restart.

**Step 1: edit the compose file.** In `docker-compose.yaml`, change the `setup` service's `--token-version=1` to `--token-version=2`. Skipping this makes the setup binary refuse to rotate. The edit goes in the file, not on the command line, so later setup runs see the new integer.

**Step 2: execute from `mcp-tunnel/`.**

```bash
# export TUNNEL_ID=tnl_...                   # only if set during install
export ANTHROPIC_FEDERATION_RULE_ID=fdrl_...
export ANTHROPIC_ORGANIZATION_ID=00000000-0000-0000-0000-000000000000
# export ANTHROPIC_WORKSPACE_ID=wrkspc_...   # if the rule is workspace-scoped
export ANTHROPIC_IDENTITY_TOKEN=...          # freshly minted OIDC JWT

docker compose run --rm setup

export TUNNEL_TOKEN=$(sudo cat data/tunnel-token)
docker compose up -d cloudflared
```

The zeros are a placeholder for our organization ID.

**Acceptance test.** The change is complete when a call from Anthropic's side reaches one of the upstream MCP servers, the servers behind the tunnel's routes. An upstream server can be attached to a Managed Agent or to the Messages API. Staging runs the sample MCP server, so the tester uses `https://echo.<your-tunnel-domain>/mcp`.